So that a user can flip the approach before any generation starts, the plan summary has to say whether an avatar-with-product video will be pre-staged or composed directly. New avatar and new product on a first attempt point toward pre-staging, where a Nano Banana edit combines them into one image first. Repeat jobs with an avatar known to render cleanly can send both as separate references straight to Seedance reference-to-video (R2V). The QuickDesign skill in anthropics/claude-plugins-community gives this guidance and treats neither banana pre-stage nor direct multi-ref R2V as always correct.